**Walkthrough: the record that one approved plan leaves behind**

Consider an engineering-led organization that follows Claude Academy's AI-native SDLC playbook and starts Claude Code sessions in plan mode, where Claude writes a plan before it can edit files.

An engineer finishes iterating on the plan for a routine change and approves it personally. Had the organization classed the change as higher risk, approval would have gone to a tech lead or architect. In either case the plan and its revisions are logged, along with who accepted it.

Next, the approved plan is committed as `plan.md`. That commit adds the plan to the audit trail. It also gives a later stage something to test against: in Stage 5, Deploy, the PR (pull request) review play compares the eventual diff with the committed plan.

The organization also tracks work items in Jira, so it must decide which system is authoritative for the plan. It picks the configuration called "the repo as the source of truth". The Markdown artifacts, `plan.md` among them, are the authoritative record, and Jira references files within commits. For engineering-led organizations this can be among the cleanest arrangements, because all records sit in a single tool with one timestamp authority. The decision is made for each artifact separately, so the same organization could name a different system as the source of truth for another artifact.